`/privilege-log-review` is a skill in the litigation-legal plugin of Anthropic's claude-for-legal GitHub repository. It runs a first-pass review of a privilege log, the list of documents claimed as privileged in litigation. The skill tells Claude not to make close privilege calls. Claude is to sort entries that are obviously privileged or obviously not, and to mark the rest with a ⚠️ flag. In the skill's words, ⚠️ means "a human decides."